**For simple classification calls on Claude Opus 5.6 I send `['type' => 'disabled']` for thinking, and even at lower effort the API rejects it. Which effort level allows it?**

None does. Thinking is always on for Claude Opus 5.6, Claude Sonnet 5.6 and Claude Opus 5.5, and `['type' => 'disabled']` returns a 400 at every effort level. A thinking budget gets a 400 too. In the Anthropic PHP SDK you have two equivalent valid forms: send `thinking: ['type' => 'adaptive']`, or leave the argument out.

```php
$message = $client->messages->create(
    model: 'claude-opus-5-6',
    maxTokens: 16000,
    messages: [['role' => 'user', 'content' => 'Label this ticket: refund or bug?']],
);
```

To change how deeply these models think, adjust the effort in `outputConfig:`.